**Version reference: older MCP authentication messages in Claude Code**

Several MCP authentication errors were worded differently in earlier Claude Code versions, so the same text can point to different causes depending on the version.

**Before v2.1.222.** A claude.ai connector whose session token had been rejected by claude.ai was marked as needing authentication. Users were steered to the connector's authorization flow, which didn't resolve the state when completed.

**Before v2.1.273.** One message covered four failures:

```text
MCP server "<name>" requires re-authorization (token expired)
```

It appeared for an expired sign-in, a rejected `headersHelper` credential, a rejected static `Authorization` header, and an HTTP 403 `insufficient_scope` refusal.

**In v2.1.273, before v2.1.274.** The `insufficient_scope` case showed the `needs you to sign in again` message.

**Before v2.1.302.** Cowork sessions on the user's machine in the Claude Desktop app ended the `headersHelper` and `Authorization` header messages with `run /mcp to reconnect`, although Cowork offers no `/mcp`. Whichever ending appears, the remedy is the same: check the helper or update the `Authorization` value under `headers` in the server's configuration, then start a new task or chat in Cowork.

**Before v2.1.307.** A `claude -p` or Agent SDK run on a Mac with a locked login keychain reported the MCP server as needing authentication. From v2.1.307, when the keychain turns readable after a request has left without the stored sign-in, the failure reads `A request to MCP server "<name>" was sent without your stored credentials, so the server rejected it. The credentials are available now. Try again.`